**Everything except the noisy load-test workspace**

Load tests at a travel-booking company generate so many spans that they drown out real traffic in the tracing tool. Olu, the backend lead, wants traces from every Claude API workspace apart from that one, and he wants new teams to show up without extra work.

The fit is a telemetry destination (beta) whose `workspaces.type` is `"exclude"`. A telemetry destination is an OpenTelemetry endpoint registered with `POST /v1/organizations/telemetry_destinations`. With the `exclude` type, it covers every workspace of the organization except the workspaces on its list, so Olu lists only the load-test workspace.

One consequence needs attention. A workspace created later is covered until it is added to the list. If someone sets up a second load-test workspace, its spans flow to the collector until Olu adds it.